A startup that has never gone through an Anthropic verification program can still get the capabilities, limits, per-token prices and API behavior of the newest Mythos release. It does so by calling Claude Fable 5.2 with the ID `claude-fable-5-2`, since that is the same underlying model. The other ID, `claude-mythos-5-2` for Claude Mythos 5.2, is reserved for organizations with verified access, such as those admitted through the Cyber Verification Program.